A senior in-house attorney receives a forty-row patent chart from opposing counsel. She needs to know which rows hold up and where she can push back.

The review sub-mode of the `/claim-chart` skill, in the litigation-legal plugin of Anthropic's claude-for-legal repository, is built for auditing an existing chart:

```
/claim-chart --patent --review
```

Step 7, called Audit, tells Claude to put five questions to each row. Is the mapping supported? Is the pin cite, the exact location given for the evidence, accurate? Is the element fully accounted for? What is the strongest counter? What is the rebuttal opportunity? The output is a verdict for every row, using one of three values (`supported`, `weak` or `unsupported`), together with the vulnerabilities of the chart. She gets a row-by-row assessment as a draft, which she then reviews and verifies herself.